**`BetaClaudeTagBundleDomainAction`**

`BetaClaudeTagBundleDomainAction` is a type in the beta Claude API that says what happens to the requests covered by a Claude Tag Bundle Domain, an allow or block entry on a Bundle. It takes one of two forms. `BetaClaudeTagBundleDomainAllow` lets the requests through:

```json
{"type": "allow"}
```

`BetaClaudeTagBundleDomainBlock` refuses them:

```json
{"type": "block"}
```

More types can be added.